Fixing `already_registered` on Amazon S3 External Storage (customer-owned storage in the Enterprise Frontier Safeguards beta) depends on your AWS account's history. If another Anthropic organization has used the account, you can keep it: verify that you deployed Anthropic's setup file for this bucket, then call the Admin API's activate request again. If no other organization has used it, or the check fails once more, register a bucket under a new name with its own key and roles. Tell your Anthropic account team if that bucket fails identically.